An accountant's upload of address labels finished with three failed rows. She is about to build a new spreadsheet holding only those three, out of fear that resending the full list will cause trouble.

The tres-import-contacts skill in the TRES Finance plugin for Claude Code offers a simpler route. When an import has failures, the skill suggests retrying by running it again with the same file. Contacts that were already imported are simply updated, because the mutation is idempotent for names. Idempotent means that repeating the call with the same values leaves the same result as making it once.

She can hand over the original CSV or XLSX file again, and the failed addresses get another attempt. The skill makes its idempotence claim for names; tags go through `setCustomAccountNameLabelTags`, which replaces an address's existing tags entirely.